The page claude.ai/move-claude-science moves projects, chats, files, and project memory from the standalone Claude Science app into Claude. A user must open it on the computer where they used the app. People on Pro, Max, and Ultra plans can move their work at any time. On Team and Enterprise plans, an admin may need to allow moving the work first.